From roughly one in three to 7%: that is the fall in the false positive rate for security alerts that Anthropic reported. The company also reported broader coverage, which it called perhaps more important than speed. Analysts once lacked the time to examine lower-confidence signals, whereas each incoming alert is now enriched with context, and thousands of signals that used to be dashboard noise are handled through batch processing. Anthropic reported these changes as the impact of CLUE Triage, part of its CLUE (Claude Looks Up Evidence) platform.